After an upgrade, Samira's Claude apps gateway refuses to start, although the configuration has not been edited in weeks. Looking through it, she finds an `email_domain` written as `@example.com` and a blank entry left over among the admin groups.

Both are now boot errors. Claude Code 2.1.232 (August 13, 2026) made the gateway fail at boot on:

- empty entries in `managed.policies[].match.groups` or `admin.admin_groups`
- malformed `email_domain` values, meaning empty ones or ones containing `@`, whitespace or commas

Before that release, such values could silently match no one or grant admin access. Samira fixes the configuration by removing the blank group entry and writing the domain as `example.com`, with no `@`, spaces or commas.